**Sessions with memory stores fail at claim time**

*Odd one: since we attached a memory store, our Claude Managed Agents sessions fail the moment my webhook-driven self-hosted worker claims them. My drain loop passes the work ID, session ID, environment ID and key. What's missing?*

Your list lacks the work item's `secret`, the per-session credential that lets the worker mount the session's memory stores. Leave it out and sessions with memory stores fail at claim time. Pass it to the item handler on every call: `work_secret=work.secret` in Python's `handle_item`, `workSecret: work.secret` in TypeScript's `handleItem`, and `WorkSecret: item.Secret` in Go's `environments.HandleItemOptions`. In Python:

```python
await client.beta.environments.work.worker(workdir="/workspace").handle_item(
    work_id=work.id,
    environment_id=environment_id,
    session_id=work.data.id,
    environment_key=environment_key,
    work_secret=work.secret,
)
```

Here `work` is the item yielded by the poller. Never log the secret.